**Q: How do I add my own Skill through the Claude API? I have the files ready but can't find where to send them.**

Send them to the Create Skill endpoint of the Claude API, which is `POST /v1/skills`. You upload the files that make up the Skill, the API creates a new Skill from them, and the response is a Skill object that describes what was created, including its `id`, `display_name` and `latest_version_id`. The method matters: creation is a POST request to the `/v1/skills` path. On the Claude API the full URL is `https://api.anthropic.com/v1/skills`. A successful call returns HTTP 200 with the Skill object as JSON, and its `type` field is always `"skill"`.